**My proxy returns 403 for Claude Code artifacts**

*Question:* I'm fairly new to working behind a company proxy. When Claude tries to read an artifact, Claude Code prints `artifact content fetch failed (proxy refused the connection: HTTP 403)`. Did I lose permission to the artifact?

*Answer:* That 403 was sent by the proxy you set in `HTTPS_PROXY` or a related variable, and the artifact host never saw the request. It means the proxy refuses to tunnel to `*.frame.claudeusercontent.com`, which is where Claude Code gets artifact content. Ask whoever runs the proxy to allow that host. Missing proxy credentials show up differently, as `HTTP 407`, so for a 403 the fix is getting the host allowed.